**`roles/claude.user` is granted on the project**

`roles/claude.user` is the Google Cloud role that a self-hosted Claude Managed Agents (beta) worker needs on Claude Models on Google Cloud (Anthropic managed). The worker is the program you write to execute the agent's tools. The grant is made on the project, and it reaches every workspace inside that project. `roles/claude.admin` is accepted as well, at the cost of adding organization-level access.